Scripts are executable code files attached to skill.md, the core file of a custom Claude skill, and they allow Claude to run code as part of a more advanced skill. Anthropic's own document skills illustrate the range: they use Python (pandas, numpy, matplotlib), JavaScript/Node.js, packages that help with file editing, and visualization tools. Exercise caution when adding scripts. Skills require code execution to be enabled and are available on Free, Pro, Max, Ultra, Team and Enterprise plans.